Telling a user that an integration works when it is merely declared in `.mcp.json` misleads them, so being listed there counts only as "available", while "connected" means responding. Three marks carry the distinction. A ✓ requires a successful test, for instance a list or search call to an MCP tool. A ⚪ means "configured but not verified", is used when Claude has no way to probe, and comes with a one-line how-to. A ✗ means not found, and names the manual fallback and how to connect. These reporting rules are in the `cold-start-interview` skill of Anthropic's `legal-clinic` plugin, repository anthropics/claude-for-legal.